Alexandre Pesant, product lead at the app-building startup Lovable, named two Claude releases as turning points in what Lovable's users could build. In Anthropic's customer case study he said that "Claude Sonnet 3.5 was the first model that made agents work." Of the second release he said, "Claude Opus 4.5 was the next big step change in reliability on long-horizon tasks, unlocking a new class of projects."